**Comparison: three fact-checking skills in SEO Toolkit & AI Visibility - Automations.app**

The Claude marketplace plugin SEO Toolkit & AI Visibility - Automations.app includes three skills that test statements against evidence. According to the plugin's listing, they differ in what they examine and in what the user supplies.

| Skill | What it examines | Inputs |
|---|---|---|
| `ai-answer-fact-drift-review` | Observed AI-generated answers about a business, for material outdated statements | Actual dated example answers, current primary facts, proof of change |
| `ai-citation-evidence-scoring` | Citations in observed AI answers, for whether they support the actual claims | Dated answer screenshots or transcripts, referenced public sources |
| `ai-entity-fact-reconciliation` | Verified business facts across owned pages used by AI systems | Approved business identity, URLs, policies, product facts, page snapshots |

The first two skills both work on observed answers, meaning output that an AI system really produced, and both call for that material to be dated. Their questions differ. The drift review is about time: it identifies statements that matter and have gone out of date, which is why its inputs include the current primary facts and proof that something changed. Citation scoring is about support: it sets an answer beside the public sources that the answer referenced and evaluates whether those citations back what was claimed.

The third skill turns away from AI output and toward the business's own pages. No AI answers appear among the inputs of `ai-entity-fact-reconciliation`. It starts from an approved business identity and reconciles verified facts across owned pages that AI systems use, drawing on URLs, policies, product facts and snapshots of the pages.